# The runner egress rule as a Kubernetes NetworkPolicy

In a Claude Code self-hosted environment, sessions on your runners can reach allowed hosts through a self-hosted Agent Proxy, which is in public beta. The runner egress rule limits what each runner can connect to. On Kubernetes, that rule is a NetworkPolicy named `claude-runner-egress`, kept in `runner-egress.yaml`:

```yaml
apiVersion: networking.k8s.io/v1
kind: NetworkPolicy
metadata:
  name: claude-runner-egress
  namespace: claude-runners
spec:
  podSelector:
    matchLabels:
      egress: agent-proxy
  policyTypes: [Ingress, Egress]
  ingress:
    - from:
        - namespaceSelector:
            matchLabels:
              kubernetes.io/metadata.name: <monitoring-namespace>
      ports:
        - port: 8080
          protocol: TCP
  egress:
    - to:
        - ipBlock:
            cidr: <proxy-ip>/32
      ports:
        - port: 8443
          protocol: TCP
```

The selector picks out pods labeled `egress: agent-proxy`. Their one outbound destination is the proxy's address on TCP 8443, and their one inbound source is the monitoring namespace on TCP 8080, the health port. Fill in `<monitoring-namespace>`, or drop the whole `ingress` list when nothing in the cluster monitors that port. A cluster that scrapes session metrics also lists `9464` under the ingress `ports`.

Two properties of the cluster decide whether the policy holds. First, the network plugin has to enforce both ingress and egress policies, and it has to do so over IPv6 as well, even where pods receive only IPv4 addresses. Second, policies are additive, so another policy that grants these pods more access widens the rule and must be removed.

Apply the file from a shell that has cluster access:

```bash
kubectl apply -f runner-egress.yaml
```

Then run the egress check script. The rule is working when every line of its output prints `PASS`. Adding the node's IPv6 addresses to the script tests the plugin's IPv6 enforcement.